**"The user did not grant permission to run 'type'"**

A tool result reading `The user did not grant permission to run 'type'. Do not retry it unless the user asks you to.` means a typing call was denied approval. It shows up in runs that use the Claude SDK computer toolset, which is in beta for Python and TypeScript. The message is an error result for that one call, and the run keeps going afterward. The denial came from the approval function given to the desktop driver's constructor, `confirm`.